**Adding extra challenge without altering common tasks**

Giving above-level students an additional sub-question or an extension must leave the wording that all tiers share untouched, so the extra work goes into a separate block with its own heading. That extension has to meet the quality test in rule R7, while supports written for the Below tier are governed by rule R4. Any block a student will read, in any tier, also falls under the asset framing rules kept in `references/output.md`. These requirements come from Anthropic's `k12-lesson-differentiation` skill, where such additions are called tier-only tasks.